Success isn't evidence of protection when your company offers Enterprise Frontier Safeguards (EFS) on Claude Platform: customer traffic that lands in an unintended workspace may complete without EFS. To control where it lands, look at how the Messages API request authenticates. A single-workspace Developer API key is bound by its scope, a CLI session follows whichever profile is active, a multi-workspace federation rule needs `workspace_id` in the token exchange, and a multi-workspace credential needs the `anthropic-workspace-id` header. In every case the request's credential determines the workspace.